# Support thread: "We saved the wrong encryption key on our Claude Platform workspace"

**Admin:** In the Claude Console I opened the Data retention page (platform.claude.com/data-controls/retention), selected our production workspace at the top, picked a key under **Encryption key**, and saved. It was our staging key. How do I change it?

**Reply:** You can't change it on that workspace. A customer-managed key (CMEK), meaning a key you hold in your own key management service that Anthropic uses to encrypt your data, is attached permanently. Detaching it and swapping it are both impossible. To use the production key, create a new workspace, attach that key there, and move your traffic over.

**Admin:** Would rotating the key help?

**Reply:** Rotating the key material within the same key is supported, but the workspace stays bound to the staging key.

**Admin:** Could we move the workspace to Legacy ZDR instead?

**Reply:** No. On Claude Platform, a workspace with a key attached can't switch to **Legacy ZDR**. The attachment also turns off some features, and it can turn on Access Transparency for the workspace. If it did, Access Transparency can't be turned off.

**Admin:** Then I'll delete the staging key.

**Reply:** Hold off. Deletion is a different act from disabling or revoking, and deleting your key can't be undone.

**Admin:** What should I do for the replacement workspace?

**Reply:** Anthropic recommends learning three things before any attachment: which features a key turns off, what it encrypts, and what revocation does. Then repeat the same Console steps and check the key name before saving. With Anthropic-managed storage, saving completes the setup. If the new workspace will use customer-owned storage, connect a storage destination to your organization under **Storage destinations** before you attach the key.